**Q: Using Claude Code in VS Code: how do I get times on messages, and why is my relative `CLAUDE_CONFIG_DIR` not taking effect?**

Both answers come from Claude Code 2.1.284. For times, turn on the "Claude Code: Show Message Timestamps" setting, which is off by default. It shows a time above each prompt and response, with a date line where the day changes. As for the config directory, the release changed `CLAUDE_CONFIG_DIR` in the `claudeCode.environmentVariables` setting to apply only when it is an absolute path, so replace the relative value with an absolute one. The same change passed the variable to terminals that continue the chat.